The finance lead at a pet-sitting marketplace is forecasting what the booking assistant will cost now that its repeated instructions are reused between requests. She needs to know which lines belong in the spreadsheet.

With Claude prompt caching, input charges fall into three parts. Cache writes apply when new content is stored, and for the 5-minute lifetime (TTL) they cost 25 percent more than base input tokens. Cache reads apply when stored content is used again; they cost a fraction of the base input price, and that fraction differs by model, so her sheet needs the rate for the specific model in use. Regular input tokens cover anything uncached.

The response `usage` gives matching counts: `cache_creation_input_tokens`, `cache_read_input_tokens` and `input_tokens`. The `cache_control` breakpoints themselves carry no charge and need no line.